**Self-test: does the reasoning survive the switch?**

Thinking blocks hold a model's reasoning within a conversation on the Claude API. For each mid-conversation model change below, decide whether those blocks are kept or dropped.

1. Claude Fable 5.1 to Claude Fable 5.2.
2. That same conversation, returned to Claude Fable 5.1.
3. Claude Sonnet 5.6 to Claude Mythos 5.2.
4. Claude Mythos 5.2 to Claude Fable 5.2.
5. Claude Fable 5.2 to Claude Opus 5.6.
6. A Claude Fable 5.2 turn retried on one of its permitted fallback targets.
7. Should your code trim the conversation before a switch that drops blocks?

**Answers**

1. Kept.
2. The reasoning that Claude Fable 5.2 added is dropped, because Claude Fable 5.1 can't read those blocks. No error is raised.
3. Dropped. Switching to Claude Fable 5.2 or Claude Mythos 5.2 preserves reasoning from most models, but Claude Sonnet 5.6 and Claude Opus 5.6 are exceptions.
4. Kept. A switch between these two models holds on to the reasoning in either direction.
5. Kept. Apart from the two 5.2 models themselves, Claude Opus 5.6 is the one model on which the API doesn't drop their reasoning. The reverse move, from Claude Opus 5.6 to Claude Fable 5.2, drops it.
6. A fallback retry is treated like any other turn on a different model: the Claude Fable 5.2 reasoning is dropped unless the turn runs on Claude Opus 5.6 or Claude Mythos 5.2.
7. No. Send the whole conversation when you switch models and when you switch back. The API removes the blocks that the model can't read, leaves them off the bill, and completes the request.